**Making a slash command work with automatic hooks**

Plugin hooks in Claude Code run on their own when tool events occur, and a slash command can set up state in advance for those hooks to process. An author writing such a command is advised to spell out what the hooks are expected to do and to tell Claude how to read the output they produce. This way of pairing commands with hooks is labeled hook coordination in command-development, the slash command skill that ships in the plugin-dev plugin of anthropics/claude-plugins-official.